**Decision guide: preserved thinking on the three AWS routes to Claude**

Preserved thinking decides whether a Claude model can use a thinking block (its reasoning from an earlier turn) that your code sends back. AWS customers can reach Claude in three ways, and the feature's coverage differs among them. Start from the model and API you need.

**You need Managed Agents.** Choose Claude Platform on AWS. It offers preserved thinking through Managed Agents and through the Messages API. Neither Amazon Bedrock offering lists the feature for Managed Agents, and both list it for the Messages API alone. Outside AWS, the other two platforms that list it for Managed Agents are the Claude API and Claude Models on Google Cloud (Anthropic managed).

**You need Claude Mythos 5.2 or Claude Mythos 5.1.** Choose Amazon Bedrock (bedrock-runtime). Its Messages API covers all nine supported models: Claude Fable 5.2, Mythos 5.2, Fable 5.1, Mythos 5.1, Opus 5.6, Opus 5.5, Sonnet 5.6, Sonnet 5.5, and Haiku 5.5. Claude Platform on AWS lists no Mythos model.

**You need Claude Fable 5.2, Claude Opus 5.6, or Claude Sonnet 5.6.** Either bedrock-runtime or Claude Platform on AWS works. The latter lists seven models on both of its APIs: Claude Fable 5.2, Fable 5.1, Opus 5.6, Opus 5.5, Sonnet 5.6, Sonnet 5.5, and Haiku 5.5.

**You need Claude Fable 5.1, Claude Opus 5.5, Claude Sonnet 5.5, or Claude Haiku 5.5 over the Messages API.** Any of the three routes serves. These four models are the whole list for Amazon Bedrock, the offering distinct from bedrock-runtime.